Dog-show entries are submitted on PDF forms, and a kennel club's app has Claude complete them with helper scripts. The developer's first to-do list for Claude says only "analyze, map, fill", leaving unclear which script belongs to which stage.

Anthropic's PDF form filling workflow example for Agent Skills, where a workflow is a sequence of steps written into the Skill's instructions, works at two levels. The checklist, which Claude copies and checks off, names the script or file on every line:

```
Task Progress:
- [ ] Step 1: Analyze the form (run analyze_form.py)
- [ ] Step 2: Create field mapping (edit fields.json)
- [ ] Step 3: Validate mapping (run validate_fields.py)
- [ ] Step 4: Fill the form (run fill_form.py)
- [ ] Step 5: Verify output (run verify_output.py)
```

Beneath it, a detailed section for each step supplies the full command:

```markdown
**Step 4: Fill the form**

Run: `python scripts/fill_form.py input.pdf fields.json output.pdf`
```